**Q: My school doesn't use Illustrative Mathematics. Is a plan from the `k12-lesson-plan-creation` skill going to be full of that curriculum's vocabulary?**

The skill's instructions forbid it. According to this skill in anthropics/k12-teacher-skills, a teacher who has not confirmed using Illustrative Mathematics (IM) must not receive IM-specific terminology, either in the lesson or in chat. This is the same rule as the Copyright guardrail in its SKILL.md. When IM isn't confirmed, Claude is told to scan its working notes before proceeding and remove any mention of "Illustrative Mathematics," "IM," any MLR name (MLR 1–8), "Compare and Connect," "Stronger and Clearer Each Time," or any IM lesson or activity title.